# What a Custom Skill for Claude Contains

A custom skill is a package of specialized expertise that an organization builds to teach Claude its own workflows, domain knowledge and best practices. Anthropic also supplies pre-built skills, such as those for Excel, PowerPoint and PDF. Custom skills differ from these because the organization writes them, and they carry that organization's way of working.

## A directory with one mandatory file

On disk, a custom skill is a folder:

```
skill_name/
├── SKILL.md        # required
├── *.md            # optional extra markdown
├── scripts/        # optional executable code
│   ├── process.py
│   └── utils.js
└── resources/      # optional templates, data files
    └── template.xlsx
```

Only `SKILL.md` is required, so a folder holding that one file is a complete skill.

## Beyond markdown

The optional parts let a skill carry more than written guidance:

- **Scripts** are Python, JavaScript or other executable code for complex operations.
- **Templates** are pre-built files that can be customized, such as Excel or document templates.
- **Resources** are supporting data files, configuration or assets.

## How the contents reach Claude

Skills load through progressive disclosure, which means content arrives in stages to optimize token usage.

| Stage | Content | When loaded |
|---|---|---|
| 1. Metadata | Name and description | Always visible |
| 2. Instructions | Markdown guidance | When relevant |
| 3. Resources | Scripts and files | During execution, as needed |

In the folder above, `process.py` and `template.xlsx` belong to the third stage and load as needed while the skill executes. The name and description are the part that stays visible at all times.